In a bike-share app, a rider asks how many bikes are at the Elm Street dock, and Claude calls the dock lookup function. The rider then asks, "So is that enough for three of us?" and no call follows. The developer suspects a bug, since he never configured when functions should run.

This is the Claude API's default. The `tool_choice` parameter, which governs whether Claude calls tools, defaults to `{"type": "auto"}`. Leaving it out gives the same behavior as writing this in a Python SDK request:

```python
tool_choice={"type": "auto"}
```

Under `auto`, Claude determines on each turn whether to call a tool or respond directly. It calls one when the request maps to that tool's described capability and the answer isn't already in context. The first question met both conditions. The second matched the tool too, but the bike count was already in the conversation.